**Q: Where's the MCP Server Card schema? I expected it inline in SEP-2127.**

It is kept outside the proposal. SEP-2127, created on 2026-01-21, is an Extensions Track proposal for the Model Context Protocol, and its job is to charter the Server Card extension and to name the extension's Working Group and maintainers. A Server Card is a metadata document that describes an MCP server for discovery before a client connects.

The normative wire format is maintained in the GitHub repository `modelcontextprotocol/experimental-ext-server-card`. That covers the Server Card schema, the field definitions, the discovery mechanics and the full security analysis. This split follows the precedent set by SEP-1865 (MCP Apps).